A script or shell alias can open a Claude Code tab in VS Code with a request already typed into the prompt box. The request waits there, since the link doesn't submit it on its own. Encode the text for a URL, so that spaces become `%20`, and attach it to the open URL:

```text
vscode://anthropic.claude-code/open?prompt=review%20my%20changes
```

Here the box receives "review my changes" through the optional `prompt` query parameter.